**`"anthropic_beta"`: one name per array element**

`"anthropic_beta"` is the array in the request body where Amazon Bedrock's InvokeModel API finds the names of the Claude beta (experimental) features to enable. Every beta gets its own element:

```json
"anthropic_beta": ["feature1", "feature2"]
```

InvokeModel does not read beta names from a header. The `bedrock-mantle` endpoints of Claude in Amazon Bedrock follow the other convention and take them in the `anthropic-beta` header.